Owen figures that since he already listed the right websites on claude.ai, he can put a lone asterisk in the server-side config and move on. He's editing the secrets file of Claude Code's self-hosted Agent Proxy, where each entry describes one stored secret.

The shortcut fails. `allowed_hosts` is required in every entry, and this list, not the credential's hosts, decides where a secret may go. An item takes one of two forms:

* an exact host with at least one dot, such as `api.example.com`
* `*.` followed by a domain of at least two labels that you control

A bare `*` is refused, as are wildcards over some shared domains. Since only some are refused, Owen still has to avoid wildcards over any domain where anyone can register a name. He writes `allowed_hosts: [api.example.com]`, the one host his token needs.